**Q: I maintain a product-catalog tool: every Claude API call resends the same long style guide, one model handles all jobs, and half of them are bulk rewrites nobody waits on. Where can I save credits?**

Each thing you listed matches a way to use fewer Claude API credits.

- **The repeated style guide:** prompt caching is meant for context that repeats across requests.
- **One model for everything:** choose a model that fits each task. Model choice is one of the main drivers of monthly cost.
- **The bulk rewrites:** send work that doesn't need an immediate response through the Message Batches API, which costs 50 percent less.

To see the effect, track spend on the Cost page in the Claude Console.